**How to verify a Security posture SIEM integration**

This procedure tests a scheduled loop that copies Security posture activities (`org_security_control_attestation_updated`) from the Activity Feed of Anthropic's Compliance API into a security information and event management (SIEM) system. It requires an organization that has these activities and a Compliance Access Key that covers it, with the `read:compliance_activities` or `read:org_audit` scope.

1. Ask someone to attest to a security control. A control is one recommended setting or practice, and attesting records that person's statement about it.
2. Run the read loop against `GET /v1/compliance/activities`. Repeat it until the new activity appears in storage. Several runs may be needed, since these activities can become queryable later than the feed's usual 1-minute indexing lag.
3. Run the loop once more. The activity should still be stored exactly once. A second copy means that deduplication on `id` is not working.

The last step matters because a correct integration reads the same time span repeatedly. Each run re-reads the previous 4 hours, and one run a day goes back 15 days. An integration that ingests the whole feed needs both re-reads too, so the same test applies to it.

Once the test passes, two follow-on choices concern what the SIEM does with the events. Alerts for changes in Security posture can be keyed to the moment the integration stored an activity instead of to the activity's `created_at`. The events can also be mapped to the Open Cybersecurity Schema Framework (OCSF).